**Q: What did Austin Lau's ad production at Anthropic look like before he adopted Claude Code?**

It was manual. For Google Ads copy, the Anthropic growth marketer opened Google Sheets, brainstormed headlines and descriptions, checked character counts by hand, pasted the text into Google Ads and then started over. Visual ads were more involved. He opened Figma, copied an existing frame multiple times, switched to a Google Doc for his headline copy, and returned to Figma to paste it in. He repeated that loop across ten or more variations and multiple aspect ratios. As Lau put it in Anthropic's January 2026 article about his workflows, "All that time adds up very, very quickly."